**Experienced Python dev here. For text-to-SQL with Claude, do I need several turns, one for the schema and one for the question?**

One turn does it in the Claude Cookbook notebook "How to make SQL queries with Claude". Its `ask_claude(query, schema)` function combines the database schema and the natural language question into one prompt string and sends it as a single user message through the Anthropic Python SDK:

```python
response = client.messages.create(
    model=MODEL_NAME, max_tokens=2048, messages=[{"role": "user", "content": prompt}]
)
```

`client` is an `Anthropic()` instance, `MODEL_NAME` is `"claude-opus-5-5"`, and `max_tokens` is 2048. The function then reads the text block from the response, since a thinking block can come first, removes any Markdown code fence, and returns the generated SQL as a string. A call looks like `sql_query = ask_claude(question, schema_str)`.